Tomás, a bookkeeper for several small restaurants, begins every chat with Claude for Excel by retyping the same two lines about commas in large numbers and bold headings. When he forgets, he has to ask for the formatting afterward.

The Instructions field removes that chore. He opens Settings in the add-in sidebar and enters his preferences under Instructions, where they apply to every conversation in Excel. His two entries are "format numbers with thousand separators" and "always bold column headers". The field is also useful for currency or locale preferences and for recurring context about his workflow, such as how his monthly close runs.

There is one boundary. Instructions set in Excel apply only to Excel and are separate from Instructions set in PowerPoint or Word. If Tomás wants a similar preference in the Word add-in, he sets it there as well.